**`ExportFlow` and `PublishFlow`**

`ExportFlow` and `PublishFlow` are operation IDs in the Zoom Contact Center API, both acting on one flow identified by `{flowId}`. `ExportFlow` exports the flow and is a GET request to the `export` sub-path. `PublishFlow` publishes the flow and is a PUT request to the `publish` sub-path. The Zoom plugin in Anthropic's knowledge-work-plugins repository lists both under the Flows tag.

```
GET /contact_center/flows/{flowId}/export    ExportFlow
PUT /contact_center/flows/{flowId}/publish   PublishFlow
```